A facilities coordinator wants a sticky note placed one inch from the left edge and one inch down from the top of the first page of a US Letter document. The view-pdf skill in Anthropic's pdf-viewer plugin defines how such positions are expressed. Coordinates are in PDF points, each 1/72 inch. The origin is the top-left corner, and Y increases downward. A US Letter page measures 612×792 points. One inch in and one inch down is therefore `x` 72 and `y` 72, and a larger `y` moves the note toward the bottom of the page. Every annotation also needs three properties: an `id`, which is a unique string; a `type`, here `note`; and a `page`, which is 1-indexed, so the first page is page 1.